**In the command-development skill's deployment example, you build first and then test, correct?**

It's the other way around. In the example deployment workflow in the `advanced-workflows.md` reference of the command-development skill (plugin-dev plugin, Anthropic's `claude-plugins-official` repository), the slash commands run in the order `/deploy-test`, `/deploy-build`, `/deploy-execute`. The `/deploy-test` command reads the shared state file `.claude/deployment-state.local.md`, runs the tests inline, updates the state to 'tested', and then tells the user to run `/deploy-build` next. Its full text is short:

```markdown
---
description: Run deployment tests
allowed-tools: Read, Bash(npm:*)
---

Reading deployment state from `.claude/deployment-state.local.md`...

Running tests: !`npm test`

Updating state to 'tested'...

Tests complete. Run `/deploy-build` to continue.
```